**Didn't Solvely get an 8x boost in coding productivity from AI?**

The 8x figure belongs to a different activity. Anthropic's case study of Solvely.ai, an education company that builds on the Claude Platform, gives two separate numbers. Pair-coding productivity rose by 5x through AI-assisted collaboration. Research, product design, and creative brainstorming processes were accelerated by up to 8x. So the coding figure is 5x, and the 8x applies to research, design, and brainstorming work, where the key results state it as an upper bound with the words "up to 8x."